The Zoom plugin is a partner-built Claude plugin in Anthropic's knowledge-work-plugins GitHub repository, meant for planning, building and debugging Zoom integrations. Among its reference files is the Android Reference Map, which covers the Zoom Meeting SDK on Android. The map names two sources. One is the documentation at https://developers.zoom.us/docs/meeting-sdk/android/, and the other is the API reference at https://marketplacefront.zoom.us/sdk/meeting/android/index.html. The file sits at `partner-built/zoom-plugin/skills/meeting-sdk/android/references/android-reference-map.md`.